A hiking guide named Ruslan, who codes in Go during the off-season, wants Claude for Desktop to report the outlook for a trailhead. Trailheads have no street address, only coordinates, so his function has to accept a position on the map.

The Model Context Protocol (MCP) weather server in Go handles this with its forecast tool, `get_forecast`. The tool's input is the struct `ForecastInput`, which has two `float64` fields:

```go
type ForecastInput struct {
	Latitude  float64 `json:"latitude" jsonschema:"Latitude of the location"`
	Longitude float64 `json:"longitude" jsonschema:"Longitude of the location"`
}
```

The `json` tags name the parameters `latitude` and `longitude`, while the `jsonschema` tags describe each one. The handler `getForecast` receives a `ForecastInput` value called `input` and uses `input.Latitude` and `input.Longitude` to build its National Weather Service points URL.